**A teammate wants the 1-hour prompt cache on everything "just in case." Our Claude pipeline fires requests back to back. Does that cost us anything?**

It does. With turns only seconds apart, the default 5-minute cache never gets the chance to expire, so the extra lifetime buys nothing while new content is written at 2x the input price instead of 1.25x. For that traffic pattern, the 5-minute default is the right pick on every Claude model.

Anthropic measured the difference on a small bug-triage agent with no pauses between turns. The 5-minute default came out about 19% cheaper than the 1-hour setting on Claude Sonnet 5.5, and about 15% to 18% cheaper on Claude Opus 5.5.